A slide for Monday's meeting claims that a workout-plan generator saves three cents per plan, on average, at the shallower reasoning setting and loses only two plans out of forty. Both numbers come from a single run at each setting.

Neither supports a decision yet. In a Claude API effort sweep, where identical requests run at different `output_config.effort` levels, single-run gaps of a task or two in pass rate, or of cents in mean cost, fall within noise. The way to resolve them is repeat trials, limited to the settings still in contention. Those trials bill tokens too, so the developer should estimate what they would cost and present that figure alongside the proposal. The team can then choose between paying for the repeats and treating the two settings as not yet distinguished.